# Troubleshooting: programmatic tool calls that the Claude API will not accept

Programmatic tool calling lets Claude write code that invokes your tools from inside a code execution container. It needs the code execution tool at version `code_execution_20260120` or later and a supported model, such as `claude-opus-5-5`. A call is programmatic when its `tool_use` block has a `caller` whose `type` is a code execution version.

**Problem: the reply to a pending call mixes results with text.**
While programmatic calls are waiting for results, the user message may hold `tool_result` blocks and nothing else. This message is invalid even though the text comes last:

```json
{
  "role": "user",
  "content": [
    {
      "type": "tool_result",
      "tool_use_id": "toolu_01",
      "content": "[{\"customer_id\": \"C1\", \"revenue\": 45000}]"
    },
    { "type": "text", "text": "What should I do next?" }
  ]
}
```

Delete the `text` block to make it valid. The rule is specific to calls made from code execution. Replies to regular client-side tool calls can still carry text after the results.

**Problem: a result contains an image or a document.**
Inside each `tool_result` that answers a programmatic call, `content` has to be a string or `text` blocks. Image blocks, document blocks and every other block type are rejected.

**Problem: a tool cannot be made callable from code.**
Check what kind of tool it is. Tools supplied by an MCP connector are excluded from programmatic calling. So are the computer use toolset (`computer_toolset_20260801`) and the browser use toolset (`browser_toolset_20260801`). For those two toolsets, the `allowed_callers` field, which says who may invoke a tool, takes only the value `"direct"`.